**Briefing: Instagram Posts Skills - Automations.app**

Instagram Posts Skills - Automations.app is a plugin listed in the Claude marketplace on claude.com. It bundles 12 Instagram Posts Agent Skills. The listing describes their range as static feed post briefs, single-image design, carousel storyboards, captions, educational and product posts, offers, social proof, brand voice, accessibility, and approval-ready publishing handoffs. This briefing covers three of the skills that produce content, as the listing describes them.

**Carousel structure.** A carousel is a post made of several slides viewed in order. The `instagram-carousel-storyboard` skill plans a new static-image carousel or revises an existing one. Its work covers the sequence, the copy for each slide, the visual system, continuity, the payoff and a clear next step.

**Teaching content.** The `instagram-educational-post` skill designs a practical tutorial, explainer, checklist or tip carousel for Instagram. The listing names two ingredients for these posts: credible source material and clear examples.

**Caption text.** The `instagram-caption-cta` skill drafts or improves captions for the static feed. CTA stands for call to action, the part of a caption that asks the reader to do something. The listing names five elements that the skill works toward:

- an effective first line
- a readable body
- a truthful CTA
- appropriate hashtag suggestions
- a matched destination

Each of the three has a separate focus. One shapes how the slides follow one another, one designs instructional content, and one handles the caption and its call to action.